SDK tracing for Claude takes two steps in application code: install the Anthropic SDK, then register an OpenTelemetry tracer provider. There is no permission requirement for this option. Its limit is coverage, since only clients that use the Anthropic SDK are traced, and requests that some other client sends to the Claude API fall outside it.